A C# service that runs Claude Opus 5 with thinking switched off will start receiving 400 responses after either of two edits. The first is raising effort to `xhigh` or `max`, since Opus 5 permits no-thinking requests only at `high` or lower. The second is changing the model to Claude Opus 5.5, Claude Opus 5.6 or Claude Sonnet 5.6, which refuse the off setting whatever the effort. The value being rejected in both cases is `ThinkingConfigDisabled`, the Anthropic C# SDK class assigned to the `Thinking` property.